**Tracing an authentication failure in a Claude Code plugin**

One way to isolate a credentials problem is to call the MCP (Model Context Protocol) server's HTTP endpoint directly and expect 200 OK. This example uses a `/mcp/health` path:

```bash
curl -H "Authorization: Bearer $API_TOKEN" \
     https://api.example.com/mcp/health
```

To watch authentication from inside Claude Code, a developer looks for sanitized header values, the progress of the OAuth flow, attempts to refresh tokens, and any authentication errors. The plugin-dev MCP authentication reference says to look for these after starting debug mode with `claude --debug`.